# Troubleshooting: 412 `heartbeat_precondition_failed` from Record Heartbeat

**Symptom.** A call to the Claude API's beta Record Heartbeat endpoint for Managed Agents self-hosted sandbox environments, `POST /v1/environments/{environment_id}/work/{work_id}/heartbeat`, fails with HTTP status 412 Precondition Failed. In the response body, `error.details.error_code` holds `heartbeat_precondition_failed`.

**Meaning.** The request carried the optional string query parameter `expected_last_heartbeat`, and its value did not match the heartbeat that the server has stored for the work item. This parameter turns the heartbeat into a conditional update, a pattern called optimistic concurrency: the caller states the value it expects, and the server refuses the call if the actual value differs. A mismatch can mean that another worker holds the lease on the work item.

**What to check.**

1. *Which heartbeat is this?* The literal `NO_HEARTBEAT` is for the first heartbeat, the one that claims an unclaimed lease. Subsequent heartbeats use a different value.
2. *Is the value echoed exactly?* After the first heartbeat, `expected_last_heartbeat` must repeat the server's previous `last_heartbeat` value exactly. That response field is the RFC 3339 timestamp of the most recent heartbeat recorded for the item, or an empty string if none has been recorded. Send back the string as received, not a reformatted copy or a time from the local clock.
3. *Could a second worker be involved?* If the value was echoed correctly and the 412 still arrives, consider that a different worker may hold the lease.

**An exception.** The server does not compare `expected_last_heartbeat` when the work item is `stopping` or `stopped`. A call that succeeds in those two states therefore does not show that the value sent was a match.

**Other failures.** Record Heartbeat can also return the Claude API's general HTTP errors, so read the status and error code before blaming a lease conflict.